**Storing a credential before adding a private marketplace over HTTPS**

Only a credential saved in advance gets Claude Code into a private plugin marketplace over HTTPS. No password dialog will appear: the git credential helper may answer from storage but may not ask the user, and setting `GIT_ASKPASS` doesn't help, since Claude Code runs no askpass program. A GitHub user whose HTTPS clone fails for lack of a stored credential should run `gh auth login` and then `gh auth setup-git`.